A `.worktreeinclude` file in your project root tells Claude Code which gitignored files to copy automatically when it creates a git worktree. It's needed because a worktree is a fresh checkout, which lacks untracked files from the main repository such as `.env` or `.env.local`. The file is written in `.gitignore` syntax. A file is copied only if it matches a pattern and is also gitignored, which means tracked files are never duplicated.